# Questions about changing or removing Claude desktop extensions

These answers cover Claude Team and Enterprise organizations that manage desktop extensions, the local MCP servers members install in Claude Desktop. All of the actions are in **Organization settings > Connectors**.

**How do we replace an extension we uploaded with a newer build?**
Open the three-dot menu on its row and pick **Upload new version**. In the new file's `manifest.json`, the `version` must be higher and the `name` must match the current one.

**Do members get the new build without being asked?**
No. If a member installed the extension from the directory, Claude Desktop downloads the update and, when the member next opens the app, asks whether they want it.

**What does Delete do?**
Selecting **Delete** in an uploaded extension's three-dot menu, then confirming, takes the extension out of the organization. It doesn't remove installed copies. Those stay on members' computers and keep running as long as the allowlist, the setting that limits members to a list of extensions, is off.

**How do we take one extension off the allowlist?**
Select **Remove from allowlist** from the three-dot menu on the extension's row. If your organization uploaded the extension, select **See details** first.

**How do we lift the restriction completely?**
Turn off the toggle labeled **Limit the desktop extensions that your team can install on their desktop.** Members can then install any extension again.